`VerdictHandler` below is a Python `BaseHTTPRequestHandler` subclass that allows every Inference hooks request (Claude Enterprise only). `HTTP/1.1` keeps the connection open between verdicts, and `self.rfile.read(...)` drains a body that can run to megabytes.

```python
from http.server import BaseHTTPRequestHandler, ThreadingHTTPServer


class VerdictHandler(BaseHTTPRequestHandler):
    protocol_version = "HTTP/1.1"

    def do_POST(self):
        self.rfile.read(int(self.headers.get("Content-Length", 0)))
        verdict = b'{"action": "allow"}'
        self.send_response(200)
        self.send_header("Content-Type", "application/json")
        self.send_header("Content-Length", str(len(verdict)))
        self.end_headers()
        self.wfile.write(verdict)


ThreadingHTTPServer(("", 8000), VerdictHandler).serve_forever()
```

It binds port 8000, so expose it at a public `https://` URL, for example behind a TLS-terminating reverse proxy on a host you control and never a reverse tunnel. No signatures are checked.